**After `/web-setup`: environment and next steps**

*I'm new to Claude Code cloud sessions and just ran `/web-setup`. Do I have to build an environment myself, and what can I do now?*

A cloud environment is the saved configuration that controls a session's network access and what runs when it starts. If you have none yet, `/web-setup` tries to create one named **Default** after it sends your GitHub token. That environment has **Limited** network access and no setup script.

Since the command only tries to create it, open the environment selector to check that **Default** exists. You can also edit it there or add environment variables.

With `/web-setup` complete, you can start cloud sessions from your terminal with the `--cloud` flag (`claude --cloud`) or set up recurring tasks with `/schedule`.